**Reproducing an analysis and vetting the pathology model**

Researchers who want to reproduce a pathology result can ask Claude to export the breakdown of all cell types for a patient in parquet format. Those who want to judge whether the model fits their question can ask, "Can you provide an overview of Owkin's Pathology Explorer model and its capabilities?" and learn about supported cell types and the pan-cancer training dataset. Both the raw data retrieval and the specification queries run through the Owkin connector in Claude.